Oluwaseun times his migration work with a kitchen stopwatch. He closes Claude Code overnight, resumes the same session in the morning, and forgets to pause or restart the watch.

The Claude Code status line, a bottom bar driven by a script that reads session JSON from stdin, can do the timing. `cost.total_duration_ms` is the wall-clock time the session has been running, in milliseconds. It accumulates across resumes and leaves out time while the session isn't running, so the night is not counted. `cost.total_api_duration_ms` is the time spent waiting for API responses, also in milliseconds. `cost.total_lines_added` and `cost.total_lines_removed` count lines of code changed.

```python
import json, sys
c = json.load(sys.stdin)["cost"]
print(f'{c["total_duration_ms"] // 60000}m total, '
      f'{c["total_api_duration_ms"] // 1000}s API, '
      f'+{c["total_lines_added"]}/-{c["total_lines_removed"]}')
```